**Our approval queue is getting long. Can I split the pauses I configured from the ones the server chose?**

Yes. In Claude Managed Agents (beta), a paused tool call has `evaluated_permission` set to `"ask"`, and the event's `evaluation` object shows which of two causes produced it:

```json
{"type": "always_ask"}
```

The policy resolved for that tool is `always_ask`, so the call waits for approval by configuration.

```json
{"type": "auto", "evaluated_permission": {"type": "ask", "reason_code": "indeterminate"}}
```

The tool is under the `auto` policy, where the server evaluates each call, and the server reached no determination on this one.

Group your queue by `evaluation.type`. Both kinds wait in the same way, and you answer them with a `user.tool_confirmation` event. Events recorded before `evaluation` was introduced lack the object; read an `"ask"` on those as `always_ask`.